**Q: What's "the baseline" in a measured Claude API latency search? I figured it was a timing number recorded on day one and pasted into each comparison table.**

The baseline is a setup, namely whatever your workload runs today, and it keeps getting run. A measured search compares changes in passes, where a pass takes a set of configurations (model x effort x thinking settings) through the same tasks in interleaved order. The current setup is always one of the configurations in that set. So a pass testing three candidates actually runs four setups, with the baseline interleaved among them on identical tasks. It does get an early run of its own at the start of the search, but that run doesn't excuse it from later passes.